**We spend weeks on due-diligence questionnaires and RFPs. If Claude fills them in, won't it just write its own answer whenever we haven't approved one?**

That is not how Anthropic's guide "The AI investment firm" describes the workflow. Claude drafts from a governed answer bank, using the firm's approved language and prior responses. It writes each answer to a due-diligence questionnaire or request for proposal (RFP) into the allocator's template and cites a source for each answer. When a question has no approved answer, Claude routes it to subject-matter experts. So in the process the guide lays out, a gap in the answer bank goes to a person at the firm, and the drafted answers each carry a citation.